**Troubleshooting Overstated Figures in a Business Pulse**

These checks follow the rules of the business-pulse skill, part of Anthropic's Small Business plugin, for cases where the numbers in an owner's report (the pulse) come out too high.

**Symptom: the revenue total is higher than the books show.**
Check whether more than one system contributed to the total. The skill ranks revenue sources with the ledger first, the payment processor second, and the storefront third. Only the chosen one provides a total. Everything ranked beneath it is limited to detail, meaning channel splits, product splits, and settlement timing.

**Symptom: two ledgers are connected and totals draw on both.**
Both ledgers are meant to be read, but only one is totaled. The skill has Claude ask the owner which ledger is the source of record and state the answer in the Appendix. Cash, revenue, and accounts receivable (AR) totals come from that ledger, and the other adds only what it uniquely holds.

**Symptom: a customer is ranked twice, once as "Total for" its name.**
This one arises inside QuickBooks alone. For a customer with sub-customers or jobs beneath it, the sales-by-customer summary returns a summary row for the parent plus a separate total row with the identical figure. Even the report's built-in top-customer list contains both. Every concentration figure calculated from those rows is overstated as a result.

To fix it, remove the rows whose metadata type marks them as a total, retain the parent summary row, and only then rank or sum. The skill describes this as a guaranteed error wherever a book uses jobs or sub-customers, and it says most books in the trades do.